# Design note: guarding recursive deletes in Claude Code on Windows

**Goal.** A `PreToolUse` hook, which Claude Code runs before a tool call executes, should deny destructive deletes whether they arrive through the Bash tool or the PowerShell tool.

**Two handlers, one script.** The matcher `"Bash|PowerShell"` admits both tools. An `if` rule, the optional per-handler filter, can name just one tool, so each tool needs a handler of its own:

```json
{
  "hooks": {
    "PreToolUse": [
      {
        "matcher": "Bash|PowerShell",
        "hooks": [
          {
            "type": "command",
            "if": "Bash(rm *)",
            "command": "powershell.exe",
            "args": ["-NoProfile", "-ExecutionPolicy", "Bypass", "-File", "${CLAUDE_PROJECT_DIR}/.claude/hooks/block-rm.ps1"]
          },
          {
            "type": "command",
            "if": "PowerShell(Remove-Item *)",
            "command": "powershell.exe",
            "args": ["-NoProfile", "-ExecutionPolicy", "Bypass", "-File", "${CLAUDE_PROJECT_DIR}/.claude/hooks/block-rm.ps1"]
          }
        ]
      }
    ]
  }
}
```

**Launch flags.** `-NoProfile` keeps startup quick by not loading the user's PowerShell profile. `-ExecutionPolicy Bypass` permits the local script file to run, except where Group Policy blocks it.

**Script logic.** `.claude/hooks/block-rm.ps1` fills `$callInput` from `[Console]::In.ReadToEnd() | ConvertFrom-Json -ErrorAction Stop`, then decides:

```powershell
$command = $callInput.tool_input.command

if ($command -match 'rm -rf|Remove-Item.*-Recurse') {
  @{
    hookSpecificOutput = @{
      hookEventName = "PreToolUse"
      permissionDecision = "deny"
      permissionDecisionReason = "Destructive command blocked by hook"
    }
  } | ConvertTo-Json
} else {
  exit 0
}
```

One pattern covers both syntaxes: `rm -rf`, and `Remove-Item` followed by `-Recurse`. Commands matching neither get no decision.

**Failure behavior.** A script that never starts cannot print a denial. To have the call denied when the script can't run, for instance under a Group Policy block, set `onFailure` to `"block"`, and set it on both handlers.